Managed settings are where an organization's administrators control Claude Code mods, the plugins whose JavaScript or TypeScript event handlers run inside Claude Code and change how it looks and behaves. Through managed settings, administrators decide whether mods run at all and which ones do. They can also enforce a policy by using a mod of their own.